The basic permissions of Claude's Microsoft 365 connector, for work or school accounts, number five. `User.Read` signs in and reads the user profile, which is the basic requirement. `openid` signs in with an organizational account, and `offline_access` maintains access to data. `email` views the email address, while `profile` views basic profile information. Write permissions are a separate group: they are requested as part of the updated consent set but used only when write tools are enabled.